"Which client method starts the approval?" asks a new hire on a crop-insurance claims summarizer who is building customer-paid Claude usage in Python.

None does. For Linked billing (Claude Platform OAuth beta), no Anthropic SDK covers `auth.claude.com`, so those requests go out as HTTP calls. The `httpx2` package comes with the Anthropic SDK and can send the pushed authorization request, which passes the approval's details from your back end:

```python
import httpx2

response = httpx2.post(
    "https://auth.claude.com/v1/oauth/par",
    json={...},  # the approval's fields
    timeout=10,
)
if not response.is_success:
    raise RuntimeError(f"Request failed: {response.status_code} {response.text}")

query = {"client_id": CLIENT_ID, "request_uri": response.json()["request_uri"]}
```

Have the function return three things: the approval URL built from `https://auth.claude.com/oauth/authorize` and `query`, the `state`, and the PKCE `code_verifier`. Redirect the browser to the URL, and store the other two on the back end, tied to the browser session and the customer's record. Endpoints can change during the beta.